An accountant named Ingrid left for a long weekend while her agent was waiting for her to approve access to a billing tool. The developer of her app, Kwame, wonders whether the request will expire or be decided for her.

Neither happens in Claude Managed Agents (beta) on Amazon Bedrock. The request is an `agent.mcp_elicitation` event, which an MCP server triggers when it needs the person who created the session to sign in or consent. The wait has no time limit and no default answer, so the tool call stays pending until a `user.mcp_elicitation_response` is sent or a `user.interrupt` reaches the thread.

There is one limit. An answer is possible only while the session accepts events, and a terminated or archived session accepts none. If Kwame's housekeeping script archives idle-looking sessions over the weekend, Ingrid will have no way to respond on Monday.